A freelance event planner pays for a Claude subscription and splits her week between a laptop at home and a phone at venues. She has heard about a shared brainstorming board in Claude and wants to know whether her subscription includes it and whether she can use it away from her desk.

According to Anthropic's changelog entry of November 10, 2026, the Claude Whiteboards beta is on all paid plans. It is available on web, desktop, and mobile, so both her laptop and her phone are covered.

Claude Whiteboards lets a team brainstorm with Claude on one shared board. One condition matters if she collaborates with larger organizations: the feature is on by default on Team plans, but it is off on Enterprise plans until an admin turns it on in Organization settings > Artifacts.